**Q: What was planned next for Respiro?**

As of Anthropic's May 1, 2026 profile, Kostiantyn Vlasenko was building two additions into the next release of Respiro, his iOS stress management app: voice-guided practices and motion exercises. He was working from a roadmap that Claude had helped him write. The work happened on top of his job as a project manager at Mythical Games, with Vlasenko logging seven or eight hours of coding sessions after finishing his regular workday. "I would say that Claude Code is my new addiction," he said.